Two numbers apply to the `description` field of a Claude Code slash command in Anthropic's example validation: 80 characters is the threshold above which a warning appears, and under 60 characters is what that warning recommends. The message is only a warning, so a long description does not fail validation:

```bash
echo "WARNING: Description length $LENGTH (recommend < 60 chars)"
```

This check is part of validate-frontmatter.sh, which appears in testing-strategies.md in the command-development skill of the plugin-dev plugin.